**Q: Can Claude Data make anything besides charts, and can it match our visual style?**

It can do both. In Claude Data, which Anthropic made generally available on November 10, 2026 as the new name for Claude Dashboards, you can work with Claude to draft data stories or narrated videos from your metrics. These are drafts, meant for you to review before you share them. As for appearance, Anthropic announced at the same time that design systems are now supported in Claude Data, so that what you produce matches your look and feel.